**Q: About to run `/design-sync` on our React design system for the first time ever. I've got ten minutes before a meeting. Is that enough, and will coworkers see the result right away?**

Ten minutes may not be enough. On a first-time sync, Claude Code verifies every component, and on a large repository that can take a few hours.

Because the repository has no earlier sync, Claude first asks you to confirm a name. It then creates a new Design System artifact, the claude.ai copy of your components that designs draw on, and gives you its link. Coworkers won't see anything yet, since the new artifact is private to you until you share it.